A chess academy's coaching agent consults a tournament rulebook while annotating games. To stop it from "improving" the rules, the developer compares checksums of the rulebook after every session.

Claude Managed Agents (beta) covers this when the rulebook is a memory store attached with `access: "read_only"`. In a self-hosted sandbox, where the SDK's `EnvironmentWorker` downloads the store into a directory under `/mnt/memory/`, the `write` and `edit` tools refuse changes there and return tool errors. Those refusals are the only memory errors that ever reach the agent.

Enforcement isn't limited to the sandbox. The memory-store endpoints also reject writes made with the session's `secret`, the per-session credential carried by the work item, so the stored rulebook is protected server-side as well. One local gap remains: `bash` can still change the files on disk, though those edits never sync.